**Why can't my client fetch back a file that it uploaded?**

*Self-hosted Claude Managed Agents, Files API turned on. Upload works, listing works. I planned to download the originals later too. Did I misconfigure something?*

Nothing is misconfigured. With the Files API (in preview) on a self-hosted Claude Managed Agents server, clients have four operations on their uploads: upload files, list them, read their metadata, and delete them. Downloading an upload isn't allowed, so don't plan on retrieving originals through the API.

An upload is there for the agent to use. When a message uses the file in an `image` block or a `document` block, your server includes that file in the model requests for the session. Files that clients can download are a different group: those that an agent writes under `/mnt/session/outputs` in its sandbox.